Parallel subagents are agents that take on delegated subtasks at the same time, and Claude Fable 5 dispatches them more readily than prior models. Use them frequently, and tell the model explicitly when delegation is appropriate. An example prompt:

```text
Delegate independent subtasks to subagents and keep working while they run. Intervene if a subagent goes off track or is missing relevant context.
```